While reading Python code in the openshell-policy reference of `anthropics/claude-quickstarts`, a university student reaches a package that looks machine-written. He wonders what produced it and from which inputs.

The package is `src/cmapolicy/_proto/`, and it contains the reference's Python gRPC client, the code for making remote procedure calls defined by OpenShell's protocol. It is generated by a script:

```
scripts/gen-proto.sh
```

The script's inputs are the four protocol definition files in `third_party/openshell/`, which were copied unchanged from NVIDIA OpenShell at tag `v0.1.2`. The openshell-policy reference, under `managed-agents/self-hosted-sandboxes/openshell-policy/`, is the example that proves each sandbox's policy stays within a signed limit on network access. So the student should read the definitions in `third_party/openshell/` to understand what the client is built from, and treat `src/cmapolicy/_proto/` as the output of `scripts/gen-proto.sh`.